Marisol Ortega, a litigation associate at a construction law firm, has spent three evenings taping printed emails to a conference room wall in date order. She wants to see how a dispute over a warehouse roof unfolded, but the production is large and the connections between documents keep slipping away from her.

Claude fits this work. It can build a case chronology and identify document patterns across a large discovery production, meaning the documents exchanged in a lawsuit. Claude synthesizes information across many documents at once, and when that is combined with Marisol's legal expertise, patterns surface that could take days to find by hand.

She uploads the discovery documents, explains what she needs to understand about the case, and asks for a chronology. Before anything goes into a filing, she checks the dates and citations against her own records.